Dispatchers at Wei's trucking company want to ask Claude about storm warnings in a given state, and they often type the state code in lowercase. Wei, who writes the company's Kotlin tooling, needs a function that turns a state into readable alert text.

The Kotlin Model Context Protocol (MCP) weather server tutorial defines a suspend extension function on Ktor's `HttpClient`, whose default URL is `https://api.weather.gov`:

```kotlin
suspend fun HttpClient.getAlerts(state: String): List<String> {
    val alerts = this.get("/alerts/active/area/${state.uppercase()}").body<AlertsResponse>()
    return alerts.features.map { feature ->
        """
            Event: ${feature.properties.event}
            Area: ${feature.properties.areaDesc}
            Severity: ${feature.properties.severity}
            Status: ${feature.properties.status}
            Headline: ${feature.properties.headline}
        """.trimIndent()
    }
}

@Serializable
data class AlertsResponse(val features: List<AlertFeature> = emptyList())

@Serializable
data class AlertFeature(val properties: AlertProperties)

@Serializable
data class AlertProperties(
    val event: String? = null,
    val areaDesc: String? = null,
    val severity: String? = null,
    val status: String? = null,
    val headline: String? = null,
)
```

`state.uppercase()` capitalizes the input before it enters the path. The National Weather Service response is read as `AlertsResponse`, and each alert feature becomes one formatted string in the returned list.